Thinking blocks, the parts of a Claude API response that hold Claude's thinking, must be stored and sent back during a tool loop, the exchange in which Claude calls tools and the application returns results. In other turns, sending them back is recommended and not required. The reason for the recommendation is that the models that keep earlier thinking blocks use that reasoning.